# Comparing the four poller demos for self-hosted Managed Agents sandboxes

Four demos in `managed-agents/self-hosted-sandboxes/` of the anthropics/claude-quickstarts repository poll for work. They treat a self-hosted environment as a queue of sessions. In the Docker pair, the host uses the environment key to run `ant beta:worker poll --on-work on-work.sh`, and that script starts a short-lived Docker container for each session it is handed. The other two demos keep the same host side. The differences lie in where a session runs.

| Demo | Host script | Where the session runs |
|---|---|---|
| `docker/` | `on-work.sh` | Local Docker container |
| `docker-memory/` | `on-work.sh` | Local Docker container |
| `archil/` | `on-work.py` | Archil persistent sandbox with a shared EDGAR disk |
| `openshell/` | `on-work.sh` | NVIDIA OpenShell sandbox confined by `policy.yaml` |

**`docker/`** gives each container the environment key and has it run `ant beta:worker run`.

**`docker-memory/`** swaps the CLI worker for the Python SDK's `EnvironmentWorker`, in `worker.py`. The container's only credential is a per-session token. The session's memory store appears at `/mnt/memory/<slug>` and is synced back.

**`archil/`** needs more preparation, described in its README: extra Archil credentials, `pip install -r requirements.txt`, and a data load with `python seed.py` that is done once. Sessions are created through its `./fanout.sh` wrapper.

**`openshell/`** also runs `ant beta:worker run`, and the worker receives the per-session token piped over stdin. Each sandbox belongs to one session. When the worker exits, `on-work.sh` stops the sandbox, and the session's next message causes a restart. The log marks the first start with `(creating)` and later ones with `(restarting)`.